Some users need vulnerability scanning with model access through a third-party provider. Others have Zero Data Retention (ZDR) requirements, or want the scanner placed directly in their own workflows with no dependence on Anthropic's hosted agent infrastructure. For these cases Anthropic offers a feature that is distinct from hosted Claude Security (beta, Enterprise plans) yet shares its underlying technology: the Claude Security plugin for Claude Code.